Usage exports from Claude for Government contain metering data only. Anthropic's stated reason, given on July 7, 2026, is that agencies can then answer ATO (authorization to operate) and IG (inspector general) requests without moving sensitive material. Security teams and authorizing officials also get documentation that supports the agency ATO process.